Agents at an airline loyalty program keep overriding the automatic sorter. It puts a message in the "upgrades" queue with no hint of why, so nobody trusts it, and the developer cannot tell what to fix when it is wrong.

Many traditional machine learning models offer little insight into how they decide. The need for explanations is one of the indicators for routing tickets with Claude. Claude can give a short explanation of each classification, which helps a support team trust the automation and adjust it when needed. The loyalty program's developer can ask for that brief explanation along with the category in the classification prompt sent through the Claude API. Agents then have a stated reason to review, and the developer has something to work from when adjusting the routing.